**Can I paste `kubectl -n mcp-tunnel delete secret mcp-tunnel tunnel-connect` as is to clear a Claude Enterprise MCP tunnel's credentials from our Helm install? We brought our own CA and certificate.**

Edit it first, because the command must name each Secret that the install holds. List them with `kubectl -n mcp-tunnel get secrets`, looking for `mcp-tunnel` and every Secret that you created for a token, a certificate authority (CA) or a certificate. If you found these four, you'd run:

```bash
kubectl -n mcp-tunnel delete secret mcp-tunnel tunnel-connect tunnel-ca tunnel-tls
kubectl -n mcp-tunnel get pods,secrets
```

The second command is your check: it should show nothing from this install. On Argo CD, any renewal pods that stay are the one exception. Names change after replacing a connect token or your own CA, so use the names in the listing.